**Q: I'm new to trading systems. If exchanges all just take orders and send prices, can't a firm like Optiver write one connection and use it everywhere?**

No. Optiver's systems have to connect to an exchange before they can trade on it, and each exchange has its own version of the protocols that carry orders and prices. Anthropic's case study on Optiver explains that every connection needs a session-management component. That is the software responsible for login, heartbeats, message sequencing and error recovery. Optiver provides liquidity across more than 100 exchanges, and building these components is one of the jobs for which it now uses Claude Code.